**I've noticed Claude Opus 5.6 thinks at length early in a long agent run and much less near the end. I have a task budget set. Is that a bug?**

That pattern is expected. A task budget is an advisory token allowance for the full agentic loop, set in `output_config.task_budget` (Messages API beta, header `task-budgets-2026-03-13`). Thinking tokens are included in the count, along with tool calls, tool results and output.

Adaptive thinking lets Claude determine when and how much to use extended thinking. Because that thinking draws from the same allowance, Claude Opus 5.6 scales it down as the budget depletes. When you choose `total`, account for thinking tokens as part of the spend.